Earlier in the afternoon, Dev saw a security finding appear after Claude Code changed a query in his inventory service, and he watched Claude resolve it. Later he asked Claude to commit. The commit went through and no second report followed, so he suspects that something broke.

Silence is expected here. The security-guidance plugin for Claude Code reviews the diff at the end of each turn (one round of message and reply), then runs a deeper background review when Claude runs `git commit` or `git push` through its Bash tool. If the commit review's findings duplicate what the end-of-turn review already reported, Claude is not re-prompted. A clean commit therefore produces no visible output from the commit layer. Dev has nothing to change, though a quiet commit is no guarantee, because the review model can miss issues.